**Q: Am I right that leaving the ERP disconnected weakens more than the quote itself in Claude for Manufacturing? I suspect it hits the decision on whether to bid, too.**

You are right. In Chain 1 of the plugin, which runs from RFQ to quote, two things depend on cost history: the quote-build step and the intake's bid/no-bid decision. If the ERP is not connected, both degrade to document-based comparables, meaning that comparable prior jobs come from documents instead of ERP cost records. The quote-build skill also sets a disclosure rule for this case. The chain is to say that it has degraded "rather than quietly producing weaker output."